Owen's lint script runs after Claude Code edits files and exits with code 2 when it finds a problem. He expected that to halt everything, yet the edit is on disk and Claude carries on.

His script is a `PostToolUse` hook, a command that runs after a tool call. Exit code 2 can't block anything there, because the tool already ran; Claude Code only shows the script's stderr to Claude. `PostToolUseFailure` works the same way, since the tool already failed. That is still useful for handing Claude the lint errors.

To halt the work, Owen attaches the check to `PostToolBatch`. Exit code 2 on that event does block: it stops the agentic loop before the next model call. To prevent a tool call from happening at all, the event to use is `PreToolUse`.